# Decision guide: when the CAISey example is shown

The file `providers/cais/new-advisor-example.md`, part of Anthropic's Claude for Financial Advisors plugin, holds the rules for showing a new advisor an example of what CAISey can answer. CAISey is CAIS's assistant. The questions below settle whether the example appears and what it requires.

**Is this onboarding, or a read of CAIS?** The rules are written for onboarding. A read of CAIS never shows the example.

**Has CAIS been connected?** The rules apply once CAIS is connected, so the example comes after that point in onboarding.

**Does client data have to be available?** It does not. The example is an education question about what an interval fund is and how its repurchase windows work. Since it names no client, it needs no client data. CAISey answers it from CAIS IQ, the education content of CAIS.

**Did CAISey say that its material doesn't cover the question?** If so, there is nothing to show the advisor. This outcome has occurred: the file records that CAISey has answered that way where CAIS held no CAIS IQ content.

The last two points are linked through CAIS IQ. The answer is drawn from that education content and not from any client's records, and the case in which CAISey has reported no coverage is the one where CAIS held none of that content. When the setting is onboarding, CAIS is connected and CAISey does answer, the remaining rules in the file govern how the answer is displayed.